**Q: People using my agent can type commands directly, and there's one I don't want them invoking by hand. Can I intercept it before Claude sees it?**

Yes, if you're on the TypeScript Claude Agent SDK. Register a callback for the `UserPromptExpansion` hook event. It fires when a user-typed command, or an MCP prompt, expands into a prompt, at the point before that prompt reaches Claude. From there you can block a command from direct invocation, or add context when someone types a skill.

There are two limits to know. The hook doesn't fire when Claude invokes a skill itself, so it won't see those invocations. It is also TypeScript-only, which means the Python Agent SDK has no `UserPromptExpansion` event.